**Anything, Base44, Bolt.new and Bubble**

Anything, Base44, Bolt.new and Bubble are app-building platforms in the Powered by Claude directory on claude.com. Anything is a conversational coding platform that, by its description, turns plain English into production-ready apps, handling mobile, web, design, AI, backend, databases, auth, hosting and payments. Base44 enables organizations to rapidly build secure, AI-powered web applications. Bolt.new creates apps and websites through AI chat. Bubble combines AI with visual development so that anyone can launch web and mobile apps without code.